**Q: I'm merging the `agent` field of `session.updated` into my cached config as a patch. Is that right for Managed Agents on Bedrock?**

No, replace your cached copy. On a `session.updated` event in the beta Managed Agents API on Amazon Bedrock, `agent` is a complete snapshot of the session's effective agent configuration after the update, not a diff. It appears only when the update changed `agent`, meaning its tools or mcp_servers.

Two other fields are conditional in the same way. `title` holds the new title and is present only if the title changed. `budget` is present only if the budget changed: it carries the new budget when one was set or replaced, and null when the update removed the budget. A missing `budget` and a null `budget` therefore mean different things.